**Q: How do I check a Zoom webhook's signature in Node? Which headers, which hash?**

The Zoom plugin's meeting-events example (in the anthropics/knowledge-work-plugins repository) uses two request headers: `x-zm-signature`, which holds the signature to check, and `x-zm-request-timestamp`. It joins `v0`, the timestamp and the JSON-stringified body with colons, then computes an HMAC-SHA256 of that string keyed with the webhook secret, encoded as hex. The expected signature is that digest with `v0=` in front, and the request passes when it equals `x-zm-signature`.

```javascript
function verifyWebhookSignature(req, webhookSecret) {
  const signature = req.headers['x-zm-signature'];
  const timestamp = req.headers['x-zm-request-timestamp'];
  const payload = `v0:${timestamp}:${JSON.stringify(req.body)}`;

  const expectedSignature = `v0=${crypto
    .createHmac('sha256', webhookSecret)
    .update(payload)
    .digest('hex')}`;

  return signature === expectedSignature;
}
```